A student reading through Claude Code's published plugin source sees that analytics rows describe the machine's environment. He has an API token in one environment variable and a shell installed under a long custom path, and he asks what the code does with values like those.

Claude Code's `telemetry` mod treats certain variables as yes-or-no facts. A variable whose value is a secret, or whose value names a person or a host, is read for whether it is set and nothing more. The value itself is not used.

The shell has its own rule. It is recorded as its basename, the last part of the path, taken from a closed list, so the directories leading to it are not what the row holds. Both rules belong to the mod's wider one that nothing free-form reaches a row.